**Using `thread` on `/v1/messages`**

`thread` is the request parameter that turns an ordinary Claude Messages API call into part of a message thread, a conversation that the server keeps for a short time. It goes in a request to `/v1/messages`, and that request must also send the beta header `message-threads-2026-08-12`, because the feature is in beta. On the first turn, which also carries the full conversation, `system`, and `tools`, the parameter looks like this:

```json
"thread": {"type": "create"}
```

The response that comes back is the usual message.